Four skills and a single connector make up what the Claude marketplace lists under "What's included" for one landing-page plugin. Connection to `mcp.unbounce.com` comes from the Unbounce connector. Classic pages are handled by `mcp-page-authoring` and `mcp-modernize`, AI Builder v1 pages by `mcp-ai-builder-authoring`, and user comments on the tools by `mcp-feedback`. Together these parts form the Unbounce Landing Page Builder plugin.